Where does the "before" part end and the "after" part begin? A hobbyist building a houseplant care chatbot expected to register two callbacks with the Anthropic SDK, one for the outgoing Claude request and one for the reply.

A single middleware function covers both. Middleware is code the SDK runs around each send, and one line divides it: the call to the next handler, which forwards the request. Anything above that call runs on the way out, and anything below it runs on the way back. The function then returns that call's response or a replacement for it.

```python
from typing import Any

from anthropic import APIRequest, APIResponse, CallNext


def trace(request: APIRequest, call_next: CallNext) -> APIResponse[Any]:
    print("leaving:", request.url)           # on the way out
    response = call_next(request)            # forward to the next handler
    print("arrived:", response.status_code)  # on the way back
    return response
```

This Python function returns the response unchanged.